Two credentials live in the shell profile of a developer who builds a real-estate listing writer on Claude Sonnet 5.5. One is a bearer token left over from other work, and the other is a fresh test key. The developer needs a diagnostic run to use the test key.

The script is `drop_block_probe.py`, the Python probe for preserved thinking, which checks whether edits to earlier turns invalidate `thinking` blocks. It authenticates against the Claude API's `/v1/messages` endpoint through either of two environment variables:

- `ANTHROPIC_API_KEY`, sent as `x-api-key`
- `ANTHROPIC_AUTH_TOKEN`, sent as a bearer token

When both are set, only the token is sent. To run on the test key, the developer unsets `ANTHROPIC_AUTH_TOKEN` first. The probe is first-party only, so these credentials are no route to replaying captures from Amazon Bedrock or Google Cloud Vertex AI.